When an existing Telnyx knowledge base embedding task reports a status such as partial success, a user may want to understand what that status means and what to check next, without launching a second embedding task. The Telnyx AI plugin in the Claude marketplace covers this need with the embedding-status skill, which explains the task's status and recommends the next diagnostic check while starting no new task.